**Q: I'm setting up Jira and Confluence for Claude Tag and was going to generate the token from my own Atlassian login, since I already have access to everything. Any reason not to?**

Yes, and it's the fact that you have access to everything. The Claude Tag Jira & Confluence connector can read whatever its Atlassian account can read, so a token from your login would let Claude read every project and space that you can.

Create a dedicated Atlassian account for Claude instead, for example `claude@yourcompany.example.com`. Add that account to the Jira projects and Confluence spaces that Claude should reach. With a dedicated account, Claude's reach is exactly what you grant it in Atlassian.